**Redeploys that cut off runner launches**

Priya redeploys her company's session-launching service on Kubernetes every week, and each rollout leaves a few developers' Claude Code sessions stuck in the queue. The service is the orchestrator for Claude Code self-hosted environments (public beta on Team and Enterprise plans), which runs a `spawn-runner` hook to start runners on demand. Stopping it abruptly kills hooks that are still running.

The `--shutdown-drain-sec` flag, available in Claude Code v2.1.299 or later, gives running hooks time to finish after `SIGTERM`. Priya kept the default settings, so the matching pair is a 70-second drain and an 85-second stop timeout in the process supervisor:

```bash
claude self-hosted-runner orchestrator \
  --environment-secret-file /etc/claude/environment-secret \
  --hooks-dir /etc/claude/hooks \
  --shutdown-drain-sec 70
```

On Kubernetes, she sets the stop timeout like this:

```yaml
terminationGracePeriodSeconds: 85
```

Under systemd, the equivalent setting is `TimeoutStopSec=85`.